Not every Claude API call in a customer-billing integration has to opt in to a beta. The test is whether the call carries `billing_policy`. If it doesn't, the Linked billing beta header is unnecessary. If it does, the developer adds that header, whose value is `user-profiles-billing-2026-10-01`. Linked billing, available on the Claude API in beta, is the feature in which a product's customers pay for Claude usage through their own Claude organizations.